Marisa is the controller at a furniture distributor, and every month-end she chases six accountants over chat to learn who is doing what and why nothing has moved. She wants one table that answers those questions.

The close-management skill, part of the finance plugin in Anthropic's knowledge-work-plugins GitHub repository, tells Claude to track each month-end close task on a close status dashboard with six attributes. Task is the task name. Owner is a person or role. Deadline is written as Day T+N, where T+1 is the first business day after month-end. Status shows where the task stands. Blocker records what is blocking the task, if it is blocked. Notes holds anything else.

```
| Task | Owner | Deadline | Status | Blocker | Notes |
```

The skill does not provide financial advice, and qualified financial professionals should review all close activities.